**`--profile` and the three settings it ignores**

`--profile` runs an `ant` CLI command under a named profile, and the resulting Claude API requests disregard three environment settings: `ANTHROPIC_BASE_URL`, any `Authorization` line in `ANTHROPIC_CUSTOM_HEADERS` (the variable for extra HTTP headers), and any `X-Api-Key` line in it. The exception is a command to which you pipe a key or token. To reach a proxy or gateway under a profile, set the profile's `base_url` or pass `--base-url`:

```bash
ant --profile "$PROFILE_NAME" --base-url "$GATEWAY_URL" models list
```